Every few weeks, Rafael connects to a build server by hand because an unattended release-notes job has lost its sign-in. The job calls Claude Code with `-p`, the non-interactive mode, and it fails with a revoked or expired OAuth token.

For a `-p` command or an Agent SDK program that uses a saved login, the immediate repair has three steps: run `claude` in the same environment, complete `/login`, then run the command or program again.

That repair needs a person at the prompt. For automation that can't sign in interactively, Claude Code offers two other credentials. Rafael can authenticate with an API key in `ANTHROPIC_API_KEY`, or he can generate a long-lived token:

```bash
claude setup-token
```

The token goes in the `CLAUDE_CODE_OAUTH_TOKEN` environment variable. A long-lived token can also expire or be revoked, which produces the same errors.